A reviewer at a solar installation company is handed a pull request titled "prep for signing authority swap" and needs to know which config lines to inspect before approving.

For a Claude Enterprise MCP tunnel whose certificate authority (CA) was created by setup, meaning that no certificate was supplied, the conditions are short. On Helm, look in `values.yaml`, or in the Application on Argo CD:

- `tunnel.domain` has a value.
- `setupTokenSecret` is the only entry under `certificates`, and it names the `tunnel-setup` Secret.
- `setup.skip` isn't `true`.

On Docker Compose, compare the `setup` service and `.env` with the reference deployment. Your own values, any forward proxy lines and any `COMPOSE_PROJECT_NAME` line are allowed to differ.

Any other value that differs gets corrected before the replacement begins. A leftover `setup.skip` of `true` in the pull request, for instance, is a reason to request changes.